For a school-lunch ordering agent on `claude-sonnet-5`, a developer built a log viewer that pulls the list of open tabs out of every tool result. It works for most steps and then crashes on any step where a click failed, because the tab list is missing.

The gap is expected behavior of the browser toolset in the Claude Python and TypeScript SDKs (beta). A driver, the subclass of `BetaAbstractBrowserToolset20260801` that operates the browser, has members for each action, and a member's return value decides what Claude reads. When the call succeeds, the SDK closes the result with a `browser_state` block, assembled from the state report the driver returns in `_browser_state` (`browserState` in TypeScript). When the call produces an error result, no `browser_state` block is attached. The viewer should treat the block as present on successful results only, and the members shouldn't append tab lists themselves.